# A conversation about automating an old warehouse program

Two engineers were planning an agent on Claude Platform. It had to copy stock counts out of a desktop inventory program and into a separate desktop scheduling application.

**Priya:** The inventory program has no API. Does that rule out an agent?

**Tomás:** No, the computer use tool is meant for cases like this. It operates a full desktop: Claude receives screenshots and issues mouse and keyboard actions, so any application a person can drive is within reach. Our task meets two of the usual reasons to choose it, since the software is legacy with no API and the workflow spans more than one desktop app. The third common reason is a visual verification step.

**Priya:** If it can do what most other tools do, why not use it for everything?

**Tomás:** Speed. It is the most general option and the slowest one, because Claude typically needs a fresh screenshot after every batch of actions. When a narrower tool covers the job, that tool is preferred.

**Priya:** Our warehouse monitors have different resolutions. Where do we declare the screen size?

**Tomás:** Nowhere in the tool entry. It looks like this:

```json
{
  "tools": [{ "type": "computer_toolset_20260801" }]
}
```

There are no display dimensions, because coordinates refer to the pixel space of whatever screenshots we return.

**Priya:** Suppose both programs get replaced by web apps next year.

**Tomás:** Then the whole task would happen inside webpages, and the browser use tool would fit better. Besides clicking and typing, Claude could call page-aware member tools such as `read_page`, `find`, `form_input` and `get_page_text`, and act on element references as well as on pixel coordinates.